**No second package is needed for `bedrock-runtime` attribution**

Teams that already send user profile IDs with the `bedrock-mantle` SDK client can attribute Claude requests on `bedrock-runtime` to end customers from the same SDK package for Amazon Bedrock, passing the ID the same way. This holds for the latest version; an earlier one attributes nothing unless you add the ID yourself. Ruby developers look for `Anthropic::BedrockClient`, Rust developers for `bedrock::Client` and PHP developers for `Bedrock\Client`. Java has `BedrockBackend`, Go has `bedrock.WithLoadDefaultConfig()` and C# has `AnthropicBedrockClient`. The client's general name is `AnthropicBedrock`.